**The AWS account I plan to link is already used by our Claude Platform on AWS organization, but I'd be linking it from a different Anthropic org. Go ahead?**

Talk to your Anthropic account team first. Four situations call for that before you link a cloud account in the Verification Portal, and yours is the third:

1. The account already has zero data retention (ZDR) or a data retention exemption.
2. You offer end customers ZDR. Plan how to separate eligible traffic before you link anything.
3. Another of your Anthropic organizations uses the account, such as the one behind Claude Models on Google Cloud (Anthropic managed) or Claude Platform on AWS.
4. The account is an AWS GovCloud (US) account or its associated standard account.